A data analyst sent two side jobs off from her Claude Code conversation and went back to her query. Glancing down later, she sees that one job's line has vanished while the other lingered for a moment, and she wonders whether she lost a result.

Those jobs were forks, subagents that inherit the conversation so far. A Claude Code fork runs in the background while you keep working. Running forks appear in a panel below the prompt input, with one row for the main session and one for each fork.

When a fork finishes successfully, Claude Code removes its row, and the result arrives as a message in the main conversation. That is where she should look for the first job's output. The row of a fork that failed or that she stopped stays for 30 seconds, the same as for any other background subagent.